**My SSH keys in managed settings seem to do nothing in Claude Desktop. Where do I start debugging?**

Begin with the location. For users with a Claude account, `sshConfigs`, `sshHostAllowlist`, and `disableDesktopLocalSessions` belong in Claude Code's managed settings on each user's computer. If Claude Code's MDM policy there sets any policy key, Desktop by default ignores these keys in the managed settings file, so they need to go in the policy. Desktop also ignores them in its own, separate device management policy.

If you use a managed settings file, such as `/Library/Application Support/ClaudeCode/managed-settings.json` on macOS, check two more things: that it is valid JSON, and that every user's account has permission to read it.